**`limit` on Get Token Usage By Dimension**

`limit` is an optional query parameter of the Claude API's beta Get Token Usage By Dimension endpoint, `GET /v1/organizations/analytics/usage`. It sets how many rows one page of the response holds. The smallest accepted value is 1, the largest is 1000, and a request that omits it gets 20 rows per page. Fan-out rows split by `cost_type` or `token_type`, which do not count toward `limit`, occur only on the cost endpoint, so they don't appear in a usage report.

```
GET /v1/organizations/analytics/usage?starting_at=2026-03-01T00:00:00Z&group_by[]=model&limit=100
```